Built-in tools, custom tools and the MCP connector are the three routes by which an agent in Claude Managed Agents (beta) gets tools. Built-in tools are provided by the platform, and Claude uses them autonomously within a session. Custom tools are user-defined: your application runs them separately and sends the results back to Claude, which continues the task with them. The MCP connector supplies the agent with tools from an MCP server.